**Image parts in messages to Claude on Amazon Bedrock**

An image part is a type of message part, meaning one item in the list of pieces that make up a message. When using Claude with Amazon Bedrock, image parts go in the user message, and each one carries exactly one image. A text part can sit in the same list to hold the question. The rule for counting is one to one: a single picture needs one image part, and three pictures need three.